Daniel, an engineering manager, codes in short bursts between meetings, often leaving Claude Code idle for half an hour. He wonders whether cached prompt content lasts through those gaps.

Claude Code on Google Cloud's Agent Platform (formerly Vertex AI) turns prompt caching on automatically, and the default TTL (time to live) is 5 minutes. For longer pauses, Daniel can request a 1-hour TTL:

```bash
export ENABLE_PROMPT_CACHING_1H=1
```

The trade-off is cost, since cache writes with the 1-hour TTL are billed at a higher rate. If he wants a finer split, he can choose one TTL for the main conversation and another for the requests Claude Code makes outside it. To switch caching off entirely, he would set:

```bash
export DISABLE_PROMPT_CACHING=1
```